**Progress update (async tool calls, Claude API)**

A progress update sends Claude partial output from an async tool call, meaning a tool call whose work goes on after its first result. It is a late result (a `tool_result` sent after the call's first one) with `status` set to `running`:

```json
{
  "type": "tool_result",
  "tool_use_id": "toolu_01",
  "content": "Job 12: 120 of 228 tests done so far. FAILED test_login",
  "status": "running"
}
```

The `content` should state that the work is still in progress. Besides the job ID, it should hold only output that the application has not already sent.